A pharmacy-shelf label generator has a deploy hook that runs unattended. Its author copied in the command she uses at her desk to chat with the agent, forgetting that the hook has no keyboard or screen behind it.

That command, the Anthropic CLI's `ant beta:sessions connect`, needs an interactive terminal unless `--web` is passed. A script follows and messages a Claude Managed Agents session with `ant beta:sessions:events stream` and `ant beta:sessions:events send` instead. The stream delivers only events emitted after it opens, so it goes first. This pattern needs `ant` 2.14.1 or later:

```sh
exec {stream}< <(ant beta:sessions:events stream --session-id "$SID" \
  --transform '{type,text:content.#(type=="text").text,err:error.message}' --format jsonl)
sleep 1
ant beta:sessions:events send --session-id "$SID" \
  --event '{type: user.message, content: [{type: text, text: "Summarize X"}]}'
```

The script then reads events from `$stream`. `ant` prints nothing on connecting, so an event sent too soon can still be missed.